# Five Questions Before Adopting the Anthropic Terraform Provider

**Our repository has no Terraform in it. Should we add Terraform to manage Claude Managed Agents resources?**
Probably not. For a project that doesn't already use Terraform, the recommended way to manage Managed Agents resources is `ant apply`, a command of the Anthropic CLI (`ant`).

**How stable is the provider?**
It is in beta, and breaking changes are to be expected.

**A Registry search might turn up similar names. Which one is real?**
Only `anthropics/anthropic` is official. A Terraform provider runs with the credentials of the person using it, so a look-alike provider would be running with your access. Don't accept one.

**We already have JSON request bodies that create agents through the Claude API. Can we translate them line by line into HCL, Terraform's configuration language?**
No, because provider arguments can be shaped differently from API request bodies. An agent's `tools` entries, for instance, are keyed by type:

```hcl
{ agent_toolset_20260401 = {} }
```

**Where do the correct arguments come from?**
Each resource has a page on the Terraform Registry under `anthropics/anthropic`, and its arguments are also documented in `docs/resources/` of the `anthropics/terraform-provider-anthropic` repository on GitHub. That repository's `examples/` directory holds working configurations. For setup and for how each resource behaves, begin with the Terraform provider docs on platform.claude.com and follow their links.